**Q: Checking my understanding: in the brand-review skill of Anthropic's marketing plugin, a compliance risk is rated High, while a harmless guideline mismatch is only Medium. Correct?**

A: Correct. The brand-review skill in the marketing plugin of Anthropic's knowledge-work-plugins repository defines three severity levels. High applies when an issue contradicts brand voice, contains compliance risk, or significantly undermines messaging. Medium applies when something is inconsistent with guidelines but not damaging. Low is for a minor style or preference issue. Compliance risk is thus one of three routes to High, since contradicting the brand voice or significantly undermining the messaging earns the same rating. Claude records the level in the Severity column of the Detailed Findings table.